Priya built a tool that answers questions about appliance manuals. Her system prompt ends with an instruction: "After each claim, copy out the full sentence from the manual that supports it." The approach works, but the replies are long and the monthly bill is higher than she planned.

Her workaround is a prompt-based citation technique. Such techniques often require Claude to write out full quotes from the document it means to cite, which increases output tokens and therefore cost. The Claude API's citations feature, supported on all current Claude models, is the alternative. Priya drops the quoting instruction and enables citations on each manual's document block in Python:

```python
{
    "type": "document",
    "source": {"type": "text", "media_type": "text/plain", "data": body},
    "title": title,
    "citations": {"enabled": True},
}
```

The response then includes structured data for all citations alongside the answer text, and her code reads the cited passages from there.